`architecting-multi-application-solutions` is a planning skill included in the Pigment plugin, which is listed in the Claude marketplace. It is used in three situations: when deciding how to split work across Pigment applications, when designing Hub-and-spoke data flows, and when planning Test & Deploy across environments.